A vineyard's harvest tracker has uploaded its own grape-grading rules and also wants Claude to produce a spreadsheet and slides. Its developer assumes that uploaded and ready-made abilities are configured in different places.

Both are Agent Skills (folders of instructions, scripts and resources), and a Messages API request lists them in the same `container.skills` array. Anthropic's pre-built Skills use `"type": "anthropic"` with a short ID such as `xlsx` or `pptx`. Custom Skills use `"type": "custom"` with an ID like `skill_01AbCdEfGhIjKlMnOpQrStUv`. Any entry can set `"version": "latest"`. Both kinds require the code execution tool in `tools`. In the Python SDK:

```python
client = anthropic.Anthropic()

response = client.messages.create(
    model="claude-opus-5-6",
    max_tokens=4096,
    container={
        "skills": [
            {"type": "anthropic", "skill_id": "xlsx", "version": "latest"},
            {"type": "anthropic", "skill_id": "pptx", "version": "latest"},
            {
                "type": "custom",
                "skill_id": "skill_01AbCdEfGhIjKlMnOpQrStUv",
                "version": "latest",
            },
        ]
    },
    messages=[{"role": "user", "content": "Grade this harvest and summarize it"}],
    tools=[{"type": "code_execution_20250825", "name": "code_execution"}],
)
```